**Walk me through what happens, in order, when I run the LSEG FX carry command.**

The `/analyze-fx-carry` command in the LSEG Financial Analytics Plugin (anthropics/financial-services) follows seven steps, five of which call an LSEG tool:

1. Gather input from the user.
2. Get the spot rate with `fx_spot_price`.
3. Price the forward at the target tenor with `fx_forward_price`.
4. Map the full carry curve with `fx_forward_curve`.
5. Assess volatility risk with `fx_vol_surface`.
6. Get historical spot context with `tscc_historical_pricing_summaries`.
7. Synthesize the report.

The first and last steps involve no tool call: one collects the currency pair and options, and the other assembles the results.